**Q: Our sensor export and maintenance records disagree on time and I can't reconcile them. Will root-cause-capa (Claude for Manufacturing plugin) just make its best guess?**

No, guessing is what the skill tells Claude to avoid. Claude is to read each system's clock and the measured skew, meaning the offset between clocks, from the `## Plant context` block instead of assuming them. It then confirms the alignment against an event that is visible in two of the systems. Where alignment cannot be verified, the instruction is to refuse to correlate. The investigation still reports something: Claude is told to say which conclusions survive anyway. Lot clustering is the skill's example of a surviving conclusion, since it does not depend on the clocks.